A new hire on a real-estate listings team gets a fresh laptop and a task: generate property descriptions with Claude on Amazon Bedrock. Before writing application code, he wants to confirm that the machine can talk to AWS at all.

Setup for Bedrock's `bedrock-runtime` endpoint assumes an AWS account with programmatic access configured. From there it takes three steps. First, he installs the AWS CLI at version `2.13.23` or newer. Second, he sets his credentials with the AWS configure command; he can also find them by opening **Command line or programmatic access** in the AWS dashboard and following the directions in the modal window. Third, he checks that the credentials work:

```bash
aws sts get-caller-identity
```

Once that check passes, the next step is installing an Anthropic client SDK or an AWS SDK such as `boto3`.